A "command center for agents," in which teams use their favorite agent natively, is how product manager Eric Liu described Notion's vision. He added that the benefit of bringing in Claude is that "people trust the intelligence of the model and the experience." Those reasons led Notion to offer agents under the Claude brand in its product. The two alternatives it could have picked were internal agents and an unbranded engine behind its own agent, the other implementation options for Anthropic's Claude Managed Agents.